**My Managed Agents environment is `limited` with package managers and MCP servers both allowed, but web search comes back with nothing. Why?**

Your configuration probably resembles this:

```json
{
  "networking": {
    "type": "limited",
    "allow_package_managers": true,
    "allow_mcp_servers": true
  }
}
```

In Claude Managed Agents, `limited` networking applies the environment's `allowed_hosts` list to the `web_search` and `web_fetch` tools. The flags `allow_package_managers` and `allow_mcp_servers` contribute no hosts to those two tools. When `allowed_hosts` lists no hosts, as above, no `web_fetch` call returns a page and no `web_search` call returns a search result. Add the sites that the agent needs to `allowed_hosts`, bearing in mind that the sandbox can then reach them as well.